**What should the connect routine for a Claude Managed Agents event consumer look like? A colleague says fetching history is only for error recovery.**

Run the same routine on every connect and every reconnect, not only after errors. The session's server-sent events (SSE) stream has no replay, so events you missed are not sent again when you open it.

1. Open the stream with `GET /v1/sessions/{id}/events/stream`.
2. Fetch `GET /v1/sessions/{id}/events`.
3. Dedupe by event ID.
4. Proceed with normal handling.

Skipping the fetch is risky. If the stream dropped while a tool call was waiting for your `user.tool_confirmation` or `user.custom_tool_result`, a client that only reopens the stream never resolves the call, and the session deadlocks.